**A ticket that stops mid-sentence**

The maintenance app that Lucía runs sometimes logs a reply from Claude Opus 5 that ends like this, even though she sends a JSON schema through structured outputs, the Claude API feature configured in `output_config`:

```plaintext
{
  "unit": "4B",
  "trade": "plumbing",
  "urgent": true,
  "summary": "The pipe under the
```

The cause is the `max_tokens` value in her request, which limits how much Claude can think and write. When Claude reaches that limit partway through, the JSON is cut off and the API returns no error. The evidence is in the response: `stop_reason`, the field that explains why Claude stopped, is `max_tokens`.

Lucía's app should discard the partial text and try again with a higher limit, for example `max_tokens=16000` after a first attempt at `max_tokens=4000`. It uses the new reply only if `stop_reason` is `end_turn`.